Voyado Customer Engagement, a plugin in the Claude marketplace, does more than answer questions about data and build dashboards, summaries and briefs. Its listing states that it "Includes an optional tool for sending improvement suggestions to Voyado." The suggestions go to Voyado, and the listing marks this tool as optional.